Suppose a Claude Managed Agents container should reach package registries, the agent's configured MCP servers and `api.example.com`, with other egress denied by default. The environment expresses that in a JSON `networking` block of type `limited`:

```json
{
  "networking": {
    "type": "limited",
    "allow_package_managers": true,
    "allow_mcp_servers": true,
    "allowed_hosts": ["api.example.com"]
  }
}
```

None of `allowed_hosts`, `allow_mcp_servers` or `allow_package_managers` is required. A developer includes whichever ones match the access that the job needs.